A robotics firm paused the agent that builds its firmware, confirmed `paused`, and then found one pod still busy. The developer wants to know how a sandbox could survive.

Three cases let a sandbox on a self-hosted Claude Managed Agents server keep running after its agent shows `paused`:

* The sandbox belongs to a session that was terminated, archived or deleted.
* The worker for that sandbox lost contact with the server.
* Someone force-stopped the sandbox's work item.

The third case deserves attention, because code running inside the sandbox can force-stop the work item itself. The `paused` status covers only what the server has recorded about the agent's own sessions, so it doesn't rule out any of these cases. The developer checks the running containers or pods, works out which case applies, and may need to stop the leftover sandbox directly.